**Turning report IDs into readable names**

Showing "Market analysis" in a spreadsheet instead of a string like `claude_proj_01KGp4eZNug9ri4kE35RSppq` needs an extra request but no extra credential. Usage and Cost Analytics API reports carry project IDs and never names, so you reuse the Analytics API key from the report and look the projects up in the Claude Enterprise Analytics API. This step follows any report grouped by claude.ai project, a beta option for Claude Enterprise organizations that have access to project tags.